The `anthropic-beta` header turns on beta features on Claude Platform on AWS just as it does on the first-party Claude API. Anthropic operates both platforms, so most new features and beta headers become available on Claude Platform on AWS with no separate integration step. Its use of the Claude API endpoints gives it feature parity with the first-party API, apart from the exceptions listed under its feature limitations.